A 1M token context window by default and a ceiling of 128K max output tokens are the size limits Anthropic lists for its two 5.1 models. The first number covers how much text the model can hold at once, and the second caps how much it can write in a response. Both figures apply equally to Claude Fable 5.1 and to Claude Mythos 5.1.